The `handbook-updates` skill in Anthropic's employment-legal plugin follows a workflow of five steps, in this order:

1. Get the change.
2. Diff it against the current handbook.
3. Find cross-references to the changed handbook section.
4. Assess the impact on state supplements.
5. Run a promise check, which asks whether the change reduces something the old version promised.